**Q: Phone photos go from our field app straight to Claude, untouched. If I add a preprocessing step, what's a sensible target?**

Shrink each image or PDF to the resolution the task requires before it goes into the Claude API request. Vision input is charged by pixel area, so this cuts input tokens directly. When you have no better number, 1280×720 is a safe default, and it caps an image near 1,200 tokens. The arithmetic matches the rate of about one token per 28×28 patch: 921,600 pixels divided by 784 is roughly 1,175. That figure depends on the current formula, so verify it against the Vision docs. Run your evaluation after the change as well, to confirm the photos still show what the task depends on.